Browser use tool support is set per platform as well as per model. For this toolset, which lets Claude work with webpages in an application-run browser through the Messages API, Amazon Bedrock (bedrock-runtime) lists 13 models, Claude Platform on AWS lists 11, and Microsoft Foundry (hosted on Azure) lists 7. A model supported on one of them may be unlisted on another. Claude Mythos 5.2, for example, appears on bedrock-runtime alone among the three.